**Background agent and Bedrock changes in Claude Code 2.1.141**

Background agents launched via `/bg` or `←←` preserve the current permission mode as of Claude Code 2.1.141, instead of reverting to default. Empty idle background sessions left over from `←` are retired automatically by the daemon after 5 minutes.

`awsCredentialExport`, used with Bedrock, always runs when configured from this release on. Previously it was skipped when ambient AWS credentials resolved, and the change fixed authentication for cross-account access.